**I prototype locally in Python with scikit-learn and seaborn. Will similar code work when Claude runs it with the code execution tool, and which interpreter version should I match?**

Match Python 3.11, which is what the Claude API's code execution container runs. Both of your libraries are already there. The pre-installed data science set consists of pandas, numpy, scipy, scikit-learn and statsmodels, and the visualization set is matplotlib plus seaborn. A typical flow of loading a table in pandas, training a scikit-learn model and drawing the results with seaborn therefore needs no setup. Check the rest of your imports before relying on them, though. The container has no internet access, so a library that isn't pre-installed can't be added at runtime.